**Is fallback credit something every Claude API app has to wire up?**

*I saw it in a changelog at work and I'm not sure whether it's homework for me.*

Probably not, unless you code the retry yourself. Fallback credit is a beta on select Claude models, available through the Messages API, that lowers the cost of sending a refused request to a second model. Server-side fallback and client-side fallback already apply it for you. If your own code handles refusals, send the `fallback-credit-2026-07-01` beta on the first request and on the retry, and put the refusal's token on the retry as `fallback_credit_token`. In the Python SDK:

```python
details = response.stop_details
if details and details.type == "refusal":
    response = client.beta.messages.create(
        model="claude-opus-4-8",
        max_tokens=1024,
        cache_control={"type": "ephemeral"},
        messages=messages,
        fallback_credit_token=details.fallback_credit_token or anthropic.omit,
        betas=["fallback-credit-2026-07-01"],
    )
```

Some refusals carry no token, which is why the code falls back to `anthropic.omit`.